**Q: My big 3D design won't load on my phone. Also, I speak Spanish. Can I use Claude 3D Builds in my language?**

Both points touch current limitations of Claude 3D Builds, which is in beta on Pro, Max, and Ultra plans. Large designs can be slow or can fail to open, and phones are especially affected. Try the web or Claude Desktop, where 3D Builds works best. On language, the answer is split: the buttons and menus are in English, but you can chat with Claude in other languages. You can describe your object and ask for changes in Spanish while clicking English labels such as "Measure" or "Share."